**Finding where a file is attached**

One file can be referenced by multiple chat messages, and those messages can belong to more than one chat. The Claude Compliance API therefore reports a file's attachments as arrays of strings and not as single values. In the Get file metadata response from `GET /v1/compliance/apps/chats/files/{claude_file_id}`, message IDs such as `claude_chat_msg_abc123` appear in `message_ids`, while chat IDs such as `claude_chat_def456` appear in `claude_chat_ids`.